**Q: I set `GIT_SSL_CAINFO` on my Claude Code self-hosted runner. What do the session and my hooks actually see? I'm writing hook scripts and want to know whether the variable is there.**

It depends on where git runs. The following holds for runners on Claude Code v2.1.283 or later that use Anthropic-managed git, where Anthropic serves the session's git.

Git inside the session gets `http.sslCAInfo` configuration naming your file in place of the variable. It also gets `http.<url>.sslCAInfo` entries that check Anthropic-managed git against the per-session certificate file, which the runner builds from the system CA bundle and your certificates. A `command` hook starts with the session's environment, so it gets the same. The `checkout` and `post-session` lifecycle hooks inherit `GIT_SSL_CAINFO` unchanged. Self-hosted environments are in public beta on Team and Enterprise plans.